**srt session refused its project directory on Windows**

When Anthropic Sandbox Runtime on Windows (alpha) refuses a session its project directory, one cause is an earlier setup that recorded a file such as the project's `.env` as a lasting exclusion from the user-profile read grant. Any directory above a recorded exclusion is barred as a write root in all sessions. Such exclusions suit stores, while per-session paths belong in `denyRead` or `credentials.files`. The fix is another run of the grant that lists only the exclusions actually wanted and sets `replaceExclusions: true`.